**When the list of Safety Cases won't load**

Reviewing your setup, one step at a time, against the procedure for getting access is the remedy when you can't list Safety Cases. It applies when the Safety Cases API answers the list request with any of three errors: 401, 403, or 404. A developer who sees a 404 on that request therefore runs the same access review as one who sees a 401 or a 403.